Rafael is investigating why Claude Code sessions go wrong after running tests, and his traces show that a command ran but not what it printed. He has been asking colleagues to paste their terminal output into chat.

Claude Code's OpenTelemetry traces (beta) can hold that output as a `tool.output` span event on the `claude_code.tool` span. Setting `OTEL_LOG_TOOL_CONTENT=1` lets Read and Bash calls record it, and on Claude Code v2.1.283 or later, MCP tools, WebFetch and WebSearch record it too. Edit and Write calls need a second variable:

```bash
export OTEL_LOG_TOOL_CONTENT=1
export OTEL_LOG_TOOL_DETAILS=1   # also required for Edit and Write
```

For test output, the first line is enough. Before adding the second, Rafael should know that `OTEL_LOG_TOOL_DETAILS` isn't limited to Edit and Write: it adds tool arguments elsewhere in the telemetry as well.